A bug-sorting assistant on Claude Fable 5.1 sometimes runs unattended and sometimes stops for an engineer's approval. Its author wants one way of reusing the long prompt that holds up in both modes.

Anthropic measured three prompt-cache settings on a 20-issue triage job with Claude Fable 5.1 at launch prices. Keep-alive means the 5-minute cache refreshed by a `max_tokens: 0` request on the unchanged prefix every 4 minutes. Mean cost per session, with each pause lasting 6 minutes:

| Schedule | 5-minute | 1-hour | Keep-alive |
| --- | --- | --- | --- |
| No pauses | $2.42 | $3.09 | $2.29 |
| 10% of turns paused | $4.50 | $2.96 | $2.36 |
| Every turn paused | $22.89 | $3.01 | $2.62 |

Keep-alive cost the least in all three schedules, which makes it a fit for this assistant. With 45-minute pauses, the 1-hour cache was cheaper.